**Anything mentioning a bug is a technical ticket, and anything mentioning security goes in the security category. That's how the example intents for Claude ticket routing work, no?**

No, related topics land under different intents in Anthropic's example taxonomy. "Software bug" is a subcategory of technical issue, but "bug reports" sit under feedback, beside feature requests and complaints. Security is divided too. "Suspicious activity reports" fall under security concerns, while "urgent security issues" fall under emergency support, along with critical system failures and time-sensitive problems. If you adopt similar splits, define each side clearly, because Claude's routing effectiveness is directly proportional to how well-defined the categories are.